**In the Java SDK I got a Claude Managed Agents `workflow_run.error` with `Optional.empty()` for the run ID. SDK bug?**

No, an empty ID means that no run was created. For agents with dynamic workflows turned on in Claude Managed Agents (beta), `workflow_run.error` reports either an error of a workflow run or a start that the server refused. It includes `error` (`Error` in C# and Go) and `workflow_run_id`, which Java spells `workflowRunId`.

With no run to point to, the ID is `null`. Java shows that as `Optional.empty()`, Python as `None`, Ruby as `nil` and Go as `""`. Check for the empty value before looking up a run, and read `error` in either case.